**Explaining an MCP task's state in words**

A status value alone does not say how far a `working` task has got, what an `input_required` task is blocked on, why one was `cancelled`, what a `completed` one did, or what went wrong in a `failed` one. A Model Context Protocol server can supply such context, for any status, in text that MAY be shown to the end user or model. SEP-2663 (created 2026-04-27), the Tasks extension, names this optional `Task` field `statusMessage`:

```typescript
statusMessage?: string;
```

Those uses are non-normative examples, and the current MCP specification supersedes SEP-2663 where it has changed.